An inline visual from Claude is built for the user's question and is not pulled from a verified source. It can therefore be wrong in ways a textbook figure usually is not. A user should view the diagram, chart or tool with some skepticism and check its content against a real source before treating it as authoritative. Inline visuals appear within Claude's chat answers on claude.ai web and in the desktop apps, on all plans while in beta, and not yet on mobile.